Resource subscriptions in the Model Context Protocol (MCP) are push-based: a subscribed client waits for notifications that a resource has changed rather than actively polling for status. SEP-1686 (Tasks), created 2025-10-20, accepted that this works for some use cases but noted that it does not serve clients that need to check status themselves. Proactively and deterministically checking whether work is still progressing was the original intent of the tasks proposal, so subscriptions fell short as a way to track long-running operations.